Shortly before a filing goes out, a senior accountant wants to be sure that nothing serious is lurking in a client's books and that the sensitive accounts were set up properly. He would prefer to see the worst problems first.

The data health features of the Dext connector for Claude do three jobs here. They surface active insights from Dext, the bookkeeping automation platform, by severity. They review workflow checks. They also verify that critical accounts, named in the marketplace listing as PAYE, dividends, DLA and entertainment, are configured correctly before filing. He can start with the listing's example question, "which clients have high-severity data health issues?", and go on to ask whether this client's critical accounts are configured correctly. The connector is read-only, so it does not edit records or file the return for him.